`$client->beta->messages->toolRunner(...)` creates the beta tool runner in the Claude API's PHP SDK. It takes `maxTokens`, `messages`, `model` and `tools`, and the result is iterated with `foreach`, yielding Claude's messages while tools run automatically. A `BetaTextBlock` exposes `text`, and a `BetaToolUseBlock` exposes the called tool's `name`. `$getWeather` and `$calculateSum` are `BetaRunnableTool` objects.

```php
$runner = $client->beta->messages->toolRunner(
    maxTokens: 1024,
    messages: [
        ['role' => 'user', 'content' => "What's the weather like in Paris? Also, what's 15 + 27?"],
    ],
    model: Model::CLAUDE_OPUS_5_6,
    tools: [$getWeather, $calculateSum],
);

foreach ($runner as $message) {
    foreach ($message->content as $block) {
        switch (true) {
            case $block instanceof BetaTextBlock:
                echo $block->text, "\n";
                break;
            case $block instanceof BetaToolUseBlock:
                echo "[Tool call: {$block->name}]\n";
                break;
        }
    }
}
```